Deleting an RBAC Group from a Claude Enterprise organization leaves that group's Claude Code managed settings matching no member, yet it does not take them out of the order of groups. In the beta Claude Code Managed Settings API, the Get RBAC Group Claude Code Managed Settings endpoint reports such a group with an `rbac_group_status` whose `type` is `deleted`, while its settings remain in `rbac_group_order`.